**Code review: a shell report of skill user counts**

A teammate submitted this script, which calls the beta Get Skill Usage endpoint and prints one line per skill:

```bash
curl -s https://api.anthropic.com/v1/organizations/analytics/skills \
    -H 'anthropic-version: 2026-10-21' \
    -H "Authorization: Bearer $ANTHROPIC_API_KEY" > skills.json

jq -r '.data[] | "\(.skill_name | sub("^plugin:"; ""))\t\(.distinct_user_count)"' skills.json
```

**Access requirements are unstated.** The request is correct, but add a comment saying that it works for organizations on a Claude Enterprise plan and needs a key with the `read:analytics` scope.

**The label comes from the wrong field.** `skill_name` always exists, yet for user skills, organization skills and plugin-delivered skills it can be an opaque id, because usage reports generally withhold user-defined names. Prefer the nullable `skill_display_name` and fall back to `skill_name`.

**The prefix stripping can go.** Display names for plugin skills arrive without 'plugin:'. They resolve for organization-shared skills and for skills from the organization's own plugin marketplaces and library. The 'unknown' bucket row needs no special handling either, since it comes labeled 'Unknown skill'.

**Only the first page is read.** Beside the `data` array, the response includes `next_page`, an opaque cursor that is null only when nothing remains. At minimum, the script should flag an incomplete report.

Suggested revision of the processing step:

```bash
jq -r '.data[] | "\(.skill_display_name // .skill_name)\t\(.distinct_user_count)"' skills.json

if [ "$(jq '.next_page' skills.json)" != "null" ]; then
  echo "More pages remain" >&2
fi
```